Halfway through drafting a long market report, a research associate worries that Claude might stop working because he has used up his allowance, and he has no idea how close he is. His Claude Enterprise admin can fix that by extending usage visibility to individual users.

With visibility extended, he sees his cost, breakdowns by product and by model, and his progress against spend limits. Anthropic's stated purpose is that no one hits a surprise cutoff. Users can also see their own usage trends over time, including which products, models and skills they rely on most and how that activity adds up in spend. Extending the visibility is the admin's choice, so the associate's first move is to ask his admin for it.